"Which AI tool you used" is an element of an AI diligence statement, the note that discloses AI's role in a piece of work and the author's responsibility for it. This element identifies the model or platform involved. Writing "Claude" is more informative than writing "an AI assistant." When several tools were used on the project, the statement should say so.